# Decision guide: choosing a starting point for Skills and frontend work

Skills are prompts and contextual resources that Claude loads on demand for specific task types. Anthropic's article "Improving frontend design through Skills," dated November 12, 2025, suggests different routes for different situations.

**You want distinctive interfaces and have nothing set up yet.** The article pointed developers to Anthropic's frontend design cookbook or to its frontend design plugin in Claude Code, which it described as new.

**You build artifacts in Claude.ai.** Artifacts are the interactive, editable content that Claude displays alongside a chat. Enable the web-artifacts-builder skill, then ask Claude to "use the web-artifacts-builder skill" when building them.

**Your organization has its own conventions.** Skills are highly customizable, so a team can write one that encodes its company design system, specific component patterns or industry-specific UI conventions. Anthropic says the result is a reusable asset for the entire development team, and organizational knowledge that persists and scales, keeping quality consistent across projects. For creating your own frontend skills, the article recommended skill-creator.

**The task is not frontend work at all.** The authors argue that models often can do more than they express by default. Their example is that Claude has strong design understanding, which distributional convergence (sampling from the high-probability center of training data) obscures without guidance. Any domain where Claude produces generic outputs despite more expansive understanding is therefore a candidate for a Skill. Their method has four parts: identify convergent defaults, provide concrete alternatives, structure guidance at the right altitude, and make it reusable through Skills.